Representative queries are the content of the evaluation suite that an enterprise requires with every Agent Skill, a packaged set of instructions for Claude. The author submits 3–5 of them for each Skill. Together they cover three kinds of case: requests where the Skill should trigger, requests where it should not trigger, and ambiguous edge cases.